One pass over a Claude stream can serve two needs in Java: text on screen right away, and the finished message afterward. The two `flatMap` steps below keep only text deltas for printing, so the collector has to see the events before they are filtered. In the Anthropic Java SDK that collector is a `MessageAccumulator`, attached with `peek(accumulator::accumulate)` at the head of the chain.

```java
MessageAccumulator accumulator = MessageAccumulator.create();
try (StreamResponse<RawMessageStreamEvent> streamResponse = client.messages().createStreaming(params)) {
    streamResponse.stream()
        .peek(accumulator::accumulate)
        .flatMap(event -> event.contentBlockDelta().stream())
        .flatMap(deltaEvent -> deltaEvent.delta().text().stream())
        .forEach(textDelta -> System.out.print(textDelta.text()));
}
```